The cold-start interview skill of Anthropic's corporate-legal plugin (anthropics/claude-for-legal) describes the question of what the user's company does as "the single most important context." Its reason is that a SaaS vendor's playbook, a hardware distributor's and a services firm's are completely different. The user can answer by pasting a link to the company website, "about" page, Wikipedia article or latest 10-K. Alternatively, one sentence will do: what they sell, to whom, and how (direct sales, channel, marketplace or subscription).